With a freshly downloaded ZIP file on her desktop, Noor opens Claude.ai to upload it and finds no place to do so. She is a PhD student who wants the scvi-tools skill, the scVI-Tools bundle for deep learning-based single-cell analysis, for her scATAC-seq project, but the Add option is nowhere in sight.

The setting to check is code execution. An individual Claude.ai user who doesn't see skills or Add should search Settings for "Code execution" and make sure it is on. The route differs on a Team or Enterprise plan, where the user contacts their team admin instead. Once skills and Add are visible, Noor opens skills in Claude, selects Add, chooses the upload option and selects the skill ZIP file.